**Any common mistake to watch for when setting up EFS on Google-managed Claude for the Cyber Verification Program?**

Yes: treating the opt-in as something that happens automatically. On Claude Models on Google Cloud (Google managed), neither Google's enrollment steps nor your bucket setup opts the project in to Enterprise Frontier Safeguards (EFS), which is in beta. Opting in is a separate step.

Using the setup guide from your Anthropic account team, set up your buckets first and then opt the project in to EFS. The Cyber Verification Program must also be on for the project. There is one exception to the opt-in: a project doesn't need it when your organization has a data retention exemption that covers the program.